An engineer who could see usage figures in the Claude Console but was shut out of cost figures ran into a role limit that Anthropic lifted on June 23, 2025. From that day, the Developer role covered the Cost page as well as the Usage page. For finer detail on traffic, such as 429 error rates or usage broken down by hour and by minute, the place to look is the Usage page, which gained those views on May 22, 2025.